**How does Carvana give a Slack agent warehouse access without every team seeing the same data?**

Carvana relies on Claude Tag's ability to run under its own scoped identities. According to Anthropic's case study, the company set up one connection to its cloud data warehouse, plus separate identities that give individual teams their own slice of the data. This handling of access is what let Carvana deploy Claude Tag everywhere. Alex Devkar, Carvana's SVP of Engineering and Analytics, said: "Claude Tag gives us the flexibility to provide teams with access to the data they need while maintaining appropriate controls. Previously, we would have had to build and maintain those protections ourselves."